The code behind a 3D printing service delivers finished slicing jobs in only one place: the handler that answers Claude's request to pause. Sometimes Claude tells the customer that slicing has begun and requests nothing, so the handler never fires.

This service relies on async tools on the Claude Messages API, where a slow call gets a `status: "running"` result first. Claude calls the declared `wait` tool when it has nothing else to do or say, but it can also end its turn. After `end_turn`, no `wait` call exists to answer. The application waits on its own until one running call has a result, then sends a `user` message with the late results. Here, the message needs only this block:

```json
{
  "type": "tool_result",
  "tool_use_id": "toolu_01",
  "content": "Job 31: slicing finished, 412 layers"
}
```

The `tool_use_id` is that of the earlier call, and a final result doesn't need a `status`.